Readers of a long answer do not have to wait for the whole thing, because the Claude API can stream text while Claude generates it. With the Anthropic Python SDK, the steps are to open a stream with a model, a `max_tokens` value and the messages, then print every piece that arrives with `end=""` and `flush=True`. The pieces come from the iterator named `text_stream`.

```python
with client.messages.stream(
    model="claude-opus-5-6",
    max_tokens=64000,
    messages=[{"role": "user", "content": "Draft a travel itinerary for Lisbon"}]
) as stream:
    for text in stream.text_stream:
        print(text, end="", flush=True)
```